After connecting its own encryption key to the production workspace, an interior design app on Claude Models on Google Cloud (Anthropic managed) expects records of Anthropic staff views for its staging workspace too. They won't come from that step. On Claude Platform, Claude Platform on AWS, and Claude Models on Google Cloud (Anthropic managed), attaching a customer-managed encryption key (CMEK) turns on Access Transparency only for the workspace that receives the key. Access Transparency writes `anthropic_access` events when Anthropic personnel view covered content, and staging, with no key, isn't switched on by production's attachment. One case is checked before this one: an organization that offers Enterprise Frontier Safeguards to its customers follows that rule instead. The design app doesn't, so the per-workspace rule applies. Coverage for the whole organization is requested through the Anthropic account representative.